**Q: My understanding is that `query()` is stateless and `ClaudeSDKClient` is the stateful one in the Claude Agent SDK. Is that right, and does the cookbook say when to pick which?**

That is right: `ClaudeSDKClient` is stateful and `query()` is stateless. The choice between them is one of the key concepts in recipe 04 of the Claude Agent SDK cookbook in anthropics/claude-cookbooks, "Migrating from the OpenAI Agents SDK" (`04_migrating_from_openai_agents_sdk.ipynb`), which explains when to use each. That notebook ports an expense-approval agent from the OpenAI Agents SDK, and it also has an observability topic: how to wire the Claude Agent SDK's OpenTelemetry export into a stack you already run.